Claude Cowork is an Anthropic product that connects to a user's desktop and files for end-to-end task completion. Anthropic sums up what it enables with the phrase "Delegate to Claude" and dates it to 2026 in its timeline of AI at work, after Claude in 2023 and Claude Code in 2025. With it, people hand work over to Claude.